**Which scan projects does a Claude Code Security webhook cover?**

An outbound webhook in Claude Code Security can cover every scan project in its workspace regardless of sharing, only the projects that are shared with the organization at the time, or one shared or private project identified by `scan_project_id`. Those three cases are written as `"all"`, `"organization_shared_projects"` and `"single_project"`, and `"unspecified"` is also an allowed value. The Claude Compliance API reports the value in the optional `scope` field of the `claude_code_security_webhook_created` activity. Expect the field to be absent on older records that predate it.